An auction house is designing a bidding-desk assistant, and its lead engineer wants to decide personally what happens between one model call and the next. She also wants the lot-lookup and price-history functions to stay on machines her team already manages.

Among the three ways to build with Claude, the Messages API gives her the most control, more than the Claude Agent SDK or Claude Managed Agents. That control comes with work attached. Her team writes the agent loop, meaning the code that calls Claude, acts on the result and continues. The team also runs its own tools and its own infrastructure. If the engineers later decide that they want less of that work, the Claude Agent SDK provides the loop and tool execution, and Claude Managed Agents has Anthropic host them along with the runtime.